Generated text is not charged as output again merely because a Claude turn paused and was continued. An essay delivered across several requests counts once toward `output_tokens`, although the earlier part is billed as input when the model sees it on a later request. The caveat involves refusals: when a second model begins refused text over again, the bill includes what the first model wrote and what the second model wrote. These are the output rules of Resumable Messages, currently in beta.